**Q:** Our company GitHub org is locked down pretty tightly. Can its security settings stop Claude from reaching our repos, and how would Claude Code tell me?

**A:** They can, and Claude Code names the control that is responsible. Three messages cover these cases:

- `Your GitHub organization has an IP allowlist that is blocking Claude`
- `Your GitHub organization requires single sign-on`
- `Your GitHub organization's identity provider (Microsoft Entra ID) has a Conditional Access policy that is blocking Claude`

The first refers to the organization's list of permitted IP addresses, the second to its single sign-on requirement, and the third to a Conditional Access policy in Microsoft Entra ID. Each points to the GitHub organization or its identity provider as the source of the block.